**`<tool>` and `<tool_input>` tags in the LangChain XML agent**

The tags `<tool>` and `<tool_input>` make up the tool-call format shown in the Claude Cookbook's Python tutorial "Claude RAG agents with LangChain v1" (March 14, 2024, langchain 0.1.11, model `claude-opus-5-5`). The first tag holds the name of the tool, and the second tag, which follows it, holds the input for that tool:

```xml
<tool>{tool name}</tool>
<tool_input>{tool input}</tool_input>
```

The tutorial explains this format by stating that Anthropic models have been trained to use XML tags.